# Worked example: reading user and tool-action data in the Claude Analytics API

An engineering lead wants to study one day of activity in an organization. In the Claude API's organization Analytics endpoints, List User Activity gives per-user activity for a given day, with cursor-based pagination:

```
GET /v1/organizations/analytics/users
```

Several object types describe user-level data. `AnalyticsUserActivity` holds per-user activity data for a given day. `AnalyticsUser` identifies a user in the organization with three fields, shown here with an illustrative email address:

```json
{
  "type": "user",
  "id": "user_...",
  "email_address": "dev@example.com"
}
```

The `type` field is always `"user"`. The `id` field is a tagged user identifier string, and `email_address` is that user's email address.

Suppose the lead also cares how often Claude Code's proposed file changes were accepted. `AnalyticsToolActions` gives accepted and rejected counts per tool for Claude Code file modification tools. The counts for a single tool type take the shape of `AnalyticsToolActionCounts`, here with illustrative numbers:

```json
{
  "accepted_count": 18,
  "rejected_count": 2
}
```

In this example, 18 tool proposals were accepted and 2 were rejected. The lead can compute from those two numbers that 18 of 20 proposals, or 90 percent, were accepted for that tool type.

For a grouped view, the dimension for grouping user activity is `AnalyticsUserGroupBy`. It has a single value, `"rbac_group_id"`, so the RBAC (role-based access control) group is the one grouping that this type offers.